**An upload refused with no explanation shown**

A member of a Claude Enterprise organization may have an upload rejected without seeing the reason that the organization's AI security server wrote, since `deny_reason` might not reach them here as it does on other frames. The rejected file isn't stored by Anthropic, and Claude never receives that copy. The block may still be incomplete: if the app extracts text on its own and sends it along with the message, that text might get through. In Inference hooks, an Enterprise-only feature, this is the result of a `deny` verdict on a file frame.